**Continue without a limit, and cap removal, need a live app**

**Continue without a limit** is the approval-page option that lets a customer link to a Linked billing app (Claude Platform OAuth, beta) with no monthly spend cap. It's offered only when the app is live, and removing a cap in the Claude Console depends on the same condition. While the app is in testing, in review, or not approved, both routes are closed. The person who links is bound by this rule, and so are the customer's Admin and Billing members.